**No project notifications on the phone**

When a thread in a Claude Code project (public beta on Pro, Max, Ultra, Team, and Enterprise plans) asks a question and your phone stays silent, active use of the project on your computer may be the reason. Moving to another app or browser tab on the computer lets new questions come through to you. Two settings are also worth trying. In the Claude mobile app, toggle the **Projects** notification setting off, then back on. At claude.ai/code, open the project's **Project settings > Notifications** and choose **Only when I'm needed** for **Phone and web**.